**Am I right that ZoomInfo's Claude connector gives more than static contact data, like hints about which accounts are ready to buy?**

Yes. The ZoomInfo connector for Claude surfaces four kinds of timely information: buying intent signals, funding events, hiring trends and executive-change scoops. ZoomInfo's listing in the Claude marketplace introduces them with the phrase "Go beyond static data" and says they let users "know which accounts are in market right now." That statement about identifying in-market accounts is ZoomInfo's own claim. A sales rep could, for example, ask in a Claude conversation whether a target account has had a funding event or a change of executives before deciding when to reach out.